A coding bootcamp instructor needs material for a session on AI-assisted programming and wants to know what a certain Anthropic collection contains before she digs through its folders. The collection is the GitHub repository anthropics/claude-code-playground, where the Anthropic DevRel team shares four kinds of content:

1. How the team actually sets up Claude Code: real hooks, `CLAUDE.md` files, `settings.json` examples and end-to-end personal workflows, with commentary on why.
2. Demos of what is possible.
3. Reusable skills that the team uses and that are not part of the official plugin marketplace.
4. Launch demos, which were shown at model launches.

For a lesson on configuration, the first kind fits, since it pairs real files with the reasoning behind them. The repository is not an official Anthropic product, and its entries come as-is.